**If our security server blocks a prompt through Claude Enterprise inference hooks, I assume the model still processes it and the user just gets a generic error. Is that right?**

Both halves of that are mistaken. Inference hooks in Claude Enterprise send each governed prompt to an AI security server, run by your organization or its security vendor, and wait for an allow or deny verdict before inference starts. When the verdict is deny, the request never reaches the model at all. The person who sent the prompt is also told why: they see the reason that your server gave for the denial. The explanation shown to the user therefore comes from the security server's own response.